A data engineer's terminal login was rejected last week because the addresses didn't match. IT now says that the directory settings in Microsoft Entra ID are corrected, and she wants to get back to coding.

Claude Code authentication can fail when Entra's SCIM provisioning and single sign-on (SSO) send different emails, because Claude matches logins to provisioned seats by exact email string. After the fix, she should re-run the login command:

```
claude auth login --sso
```

For a Console organization, the command is:

```
claude auth login --console --sso
```

She then confirms that the email matches her provisioned seat. This mismatch scenario applies to Claude Enterprise plans and Console organizations that use SCIM provisioning. It doesn't apply to Team plans, which don't have SCIM provisioning.